Ads Reporting & Optimization - Automations.app carries the Verified developer tier on its Claude marketplace listing. The marketplace defines the tier in one sentence: "Verified plugins come from developers whose identity Anthropic has verified." The developer in this case is Automations.app, which made the plugin's 18 read-only skills for ads reporting and optimization recommendations.